**Q: Apart from number formats, what does datapack-builder say about how the sheets should look: frozen panes, column widths, alignment?**

Step 3.4 of the datapack-builder skill, "Apply professional presentation", covers layout. The skill is part of the investment-banking plugin in Anthropic's financial-services repository. It tells Claude to freeze the top row and the first column on each data tab, and to set appropriate column widths, typically 12-15 characters. All numeric data is right-aligned, and all text and headers are left-aligned. Single and double underlines are added per accounting standards. The overall appearance that the skill asks for is clean and minimal.